Two clinical professors disagree. One wants to approve every document before it leaves the office; the other finds that too rigid for how her team works. The Claude for Law School Clinics plugin accommodates both, because its README treats formal review as an open question: some clinics want a hard gate, while others find it overly prescriptive. The cold-start interview, the professor's one-time setup, asks for one of three models. With the **formal review queue**, client- or court-bound output queues, the professor approves it, and all is logged. With **configurable flags, informal review**, certain triggers label output "CHECK WITH PROFESSOR," and there is no queue mechanism. With **lighter-touch**, standard safeguard labels go on everything, and the professor supervises through existing clinic structure such as case rounds and one-on-ones.